# The staircase walk over Claude model tiers and effort levels

An eval-driven cost search for a Claude-powered app looks for the cheapest configuration that still meets a quality floor, a minimum eval score fixed in advance. The candidates form a grid. Each row is a model tier, and each column is an effort level, rising from left to right. A cell is one tier at one effort.

The walk enters at low effort on the highest new-generation tier that is plausible on cost. Two cells sit outside the grid. Above it is the frontier tier's low-effort cell, an extension reserved for a failure on the top row. Below it is the old model at low effort, which serves as the round-0 diagnostic.

Each measured cell then decides the next move.

**A pass** at tier k and effort e makes that cell the incumbent, the best answer so far. Its cost is written c*. The remaining cells of row k are discarded and the walk descends one tier. After this point, a cell is entered only if its projected cost is below c*.

**A fail** at tier k and effort e sends the walk to the right, to more effort. All lower tiers are presumed to fail at effort e as well, which is the tier-monotonicity assumption. With an incumbent in place, rightward moves must also project under c*, and they end after one or two notches, since quality rises with effort too unreliably to justify a longer chase.

The search ends when two things hold together: every unprobed cell projects at or above c*, and the trigger for the upward extension has not fired. The incumbent at that moment is the result.